Claude Tag mentions people in an escalations channel only when its instructions say to. The person who receives the P1 pages, the mentions Claude sends for urgent escalations, can narrow this further. That person replies under any of Claude's posts and asks to be mentioned only when a decision is needed. In Claude Academy's triage example, Zoe receives the P1 pages, so she is the one who posts that reply.